**Q: A teammate asked how Claude Opus 5.6 was tested for safety. I checked the specs and only saw context size, pricing and so on. Where would that kind of information live?**

You want the system card. This document records Anthropic's safety evaluations of Claude Opus 5.6 and the decisions made about deploying the model. It is hosted on anthropic.com at https://www.anthropic.com/document/claude-opus-5-6-sonnet-5-6-system-card.

Two other resources are easy to confuse with it. The announcement is the launch post for Claude Opus 5.6, which was released on December 21, 2026. The system prompt, despite its similar name, is the prompt that Claude Opus 5.6 uses on claude.ai and the Claude apps. For questions about safety testing and deployment, send your teammate the system card.